Summaries, classification, database queries and subagent tasks (jobs delegated by a main agent to a helper agent) are Anthropic's examples of what it calls "high-volume, cost-sensitive work." For workloads of this kind, Anthropic built a small model that it describes as its cheapest and fastest small model: Claude Haiku 5.5, whose API model ID is `claude-haiku-5-5`.